An AI security server for Inference hooks (available to Claude Enterprise organizations only) can learn who runs or provides a tool that Claude is calling, though not which resources that tool can access. The information comes with each `tool_use` block in a tool call frame. Parse it by testing whether a key is present: missing information is dropped instead of being sent as `null`, and `type` alone is always there, as in `{"type": "client"}`. The object that carries this is `tool_info`.